**Calling Remove Workspace From Service Account with curl**

Remove Workspace From Service Account, in the Claude API's beta organization API, can be called from a shell with curl to take a service account out of a workspace:

```bash
curl https://api.anthropic.com/v1/organizations/service_accounts/$SERVICE_ACCOUNT_ID/workspaces/$WORKSPACE_ID \
    -X DELETE \
    -H 'anthropic-version: 2026-10-21' \
    -H "Authorization: Bearer $ANTHROPIC_API_KEY"
```

Despite its name, the variable `$ANTHROPIC_API_KEY` must hold an OAuth access token with the `org:admin` scope here. Admin API keys are not accepted by this endpoint.